Before asking Claude for a clinical trial protocol, a team should gather everything preclinical it has on the drug, toxicology included, together with its prior clinical data and its internal documents about the drug. One category stays out of whatever gets attached: personal health information. These attachments are required context for protocol drafting with Claude's sample Clinical Trial Protocol skill, whereas the PubMed connector is optional.